**I'm new to administering Claude Enterprise. How do we get MCP tunnels turned on, and can any organization have them?**

Access goes through your Anthropic account team, so contacting them is the step to take. MCP tunnels are the Claude Enterprise feature that connects Claude to MCP servers inside a private network with no inbound firewall ports opened. They are generally available, but not to every organization: Anthropic states that tunnels are not available for HIPAA-ready organizations. Check whether your organization is HIPAA-ready before you plan around the feature. If it is not, ask the account team for access and read Anthropic's MCP tunnels docs to get started.